**Q: How do I stop devs from running Claude Code with `--dangerously-skip-permissions` through our Claude apps gateway?**

Set `permissions.disableBypassPermissionsMode` to the value `disable` in the policy's `cli` or `code` block. That blocks the flag along with `bypassPermissions`, the mode that skips permission prompts. A companion setting, `allowManagedPermissionRulesOnly: true`, limits which permission rules from developers' own user and project settings apply.

```yaml
managed:
  policies:
    - match: {}
      cli:
        permissions:
          disableBypassPermissionsMode: disable
        allowManagedPermissionRulesOnly: true
```

Watch the nesting: the first key sits under `permissions`, while the second is a sibling of `permissions`. In a Claude apps gateway deployment, the Claude Code CLI enforces both settings, not the gateway server.